A travel agency puts its itinerary-building agents on a self-hosted Managed Agents server that sits behind two proxies, one at the network edge and one inside the cluster. The server is on a current release and the startup log looks clean, yet staff who open the console see no section for reviewing risky sessions.

When risk detection is missing from the console, the proxies are among the causes to check. Every proxy has to pass this path through:

```
/cma-server/console/features
```

Forwarding the path alone is not enough. Each proxy must pass it together with the caller's `Authorization` header.

The agency's engineer should inspect both hops, because the requirement applies to every proxy. If the edge proxy allows only a short list of paths, add this one. If the inner proxy strips headers, configure it to keep `Authorization` for this path.